Fatima, a finance analyst, is laying out a spreadsheet of who may spend how much on Claude. She needs to choose her columns before an engineer fills them.

The data comes from List Effective Spend Limits in the Claude API (`GET /v1/organizations/spend_limits/effective`), available to Claude Enterprise organizations only, not Claude Console organizations. Each row in the response's `data` array carries nine fields:

- `actor`: the user or scoped Admin API key
- `amount`: the effective limit, or `null` if none applies for this period
- `auto_raise`: details of an automatic raise, or `null`
- `currency`: the ISO 4217 billing currency code
- `period`: `daily`, `weekly` or `monthly`
- `period_to_date_spend`: spend so far in the current period
- `scope`: a scope object, such as type `user`
- `source`: the scope the limit was inherited from
- `spend_limit_id`: the identifier of the limit

Rows are per member and period, so one person can fill several spreadsheet lines.